**Q: If my code calls `events/subscribe` twice with the same details, do I end up with two webhook subscriptions?**

You end up with one. The Model Context Protocol (MCP) Events extension (SEP-3415, created 2026-10-05, status Final) makes `events/subscribe` idempotent within the caller's subscription scope. The outcome of a repeat call depends on what the server holds:

- If a subscription with the same scoped key exists, the server resets its TTL (time to live) and updates the mutable fields in place.
- If the subscription has expired, or the server restarted and lost it, the server creates a fresh subscription using the cursor (position marker) that you supplied.

Repeating the call is the intended way for clients to keep webhook subscriptions alive.